Two reviews are bothering a yoga studio owner. One says her classes are overpriced. The other complains about a studio with a similar name across town. She wants to know whether she should ask to have either taken down.

The review-reputation skill in Anthropic's Small Business plugin says removal is worth requesting only when a review clearly breaks the review platform's rules. It names four such cases:

- the review is about the wrong business
- there was no actual transaction
- it contains personal attacks
- there is an obvious conflict of interest

By that test, the review meant for the other studio is a wrong-business case, so a removal request is worthwhile. The complaint about prices fits none of the four and calls for a public reply. Even with a qualifying review, the platform makes the decision, and the skill notes that most requests are declined.